New objects under `slab/` or `safeguards-data/slab/` are what to look for when testing a Claude Platform workspace that uses Enterprise Frontier Safeguards, a beta feature. They start arriving once the bucket selection has taken effect. To produce them, use test requests free of sensitive data. The bucket to watch is the one picked in the workspace's **Sealed Safety Data storage** setting, the destination for prompts, responses and model reasoning encrypted in Anthropic's format.